**Q: Where do I change how Claude loads my connectors? I can't find the switch.**

The setting is called Tool access, and it lives inside the chat:

1. Open a chat with Claude.
2. In the lower left corner of the chat, click the "+" button. Typing "/" opens the same menu.
3. Mouse over "Connectors," then over "Tool access."
4. Pick one of the three modes: Auto, Always available, or On demand.

The mode you select applies only to that conversation, and you can come back to this menu to change it at any time.